"Mine is the administrator's key, so surely the restriction skips me," reasons the operations lead at a small software studio. He wants to remove an outdated place that his organization's monitoring data is sent to, and he assumes his higher-level credential covers it.

Anthropic's Claude changelog entry of December 16, 2026 says otherwise. API keys, including Admin API keys, can view and test telemetry destinations (the places telemetry data goes), but they cannot add, change or delete them. An Admin API key is under the same limit as any other key here. To delete the old destination, he can open OpenTelemetry settings in the Console, run `ant auth login --admin --profile otel-setup` as an admin to sign in to the ant CLI, or use a service account's `org:admin` token.